**Is there an official starting point for building a shopping agent on Claude, or do I have to design it all myself?**

There is a starting point. In a changelog entry dated Sep 2, 2026, titled "Build shopping and merchant agents from a working blueprint," Anthropic announced a blueprint for building commerce agents with Claude. The stated aim is that developers can build shopping and merchant agents "from a working reference instead of from nothing." A shopping agent in this blueprint acts for the customer, and a merchant agent acts for the store. Anthropic filed the entry under the Engineering department and the API account type.